# Command card: replacing the CA of a supplied MCP tunnel server certificate

These commands support a certificate authority (CA) change on a Claude Enterprise MCP tunnel whose server certificate you supply. You need OpenSSL 3 and access to each install. The Helm commands assume the name `mcp-tunnel`.

**Identify the old CA**

```bash
openssl x509 -in ca.crt -noout -fingerprint -sha256 | cut -d= -f2 | tr -d : | tr A-F a-f
```

Run it where the old CA's `ca.crt` is stored. The output is the SHA-256 fingerprint as lowercase hex, without a label or colons. Record it.

**Helm: retire the old certificate**

```bash
kubectl -n mcp-tunnel rollout restart deployment/mcp-tunnel
kubectl -n mcp-tunnel get pods -l app.kubernetes.io/component=gateway
```

Use these after the certificate from the new CA is deployed, and repeat them in every cluster. The restart is what stops the old certificate from being served. A cluster is done when its rollout has ended and the pod list shows no old pod.

**Docker Compose: confirm each host switched**

```bash
docker compose logs --since 1h mcp-proxy
```

Run it in the deployment directory on each host. Look for `TLS certificate reloaded` and compare its time with the moment you copied the new files, because the line must be the later of the two. A host whose containers you created again after the copy passes without that line. Continue only when all hosts meet one of the two conditions.

**After the commands**

Test the tunnel with a tool call. When it passes, give an Owner the recorded fingerprint so that the old CA can be revoked under **Certificates**.